Google Cloud users can have an Anthropic SDK automate Claude's tool-use loop in either form of Claude Models on Google Cloud, Anthropic managed or Google managed. The same holds for Amazon Bedrock, Amazon Bedrock (bedrock-runtime), Claude Platform on AWS, and Microsoft Foundry, as well as the Claude API itself. On all seven, support is in beta. The feature in question is the tool runner.